**Why tool times don't sum to the gap between requests**

Adding up the tool durations Claude Code reports to a gateway will not reproduce the time between one request and the next. Parallel calls are timed individually, and time spent on hooks and permission prompts isn't counted. A request with no durations at all is also no evidence that tools weren't used, since the first request of a new prompt, side requests, and compaction calls always go without them. Both cautions apply to the hint header `x-claude-code-prev-tool-durations`, part of the set introduced in v2.1.273.